**`reach`: what are the values and which one wins?**

In the Claude Enterprise Plugins API, `reach` condenses into a single value how far a plugin version extends on members' machines and beyond them.

- `remote`: the version declares an MCP server, a CLI, or something that counts as one. This applies whatever else it declares, so it takes precedence.
- `privileged`: the version isn't `remote`, and it meets at least one privileged condition (declaring a hook, for example) or the server couldn't rule one out.
- `contained`: neither of the above. Typically the plugin holds only skills, commands, and agents, and no file meets a privileged condition.

A version with both a hook and an MCP server is `remote`. The field can also be `null`, which means unclassified.